**A third answer to "Google managed or Anthropic managed?"**

Asked which of Google Cloud's Claude services they use, some teams should answer "neither." The question assumes that Claude was bought through Google Cloud, which offers a Google managed and an Anthropic managed option. A team falls outside both when its code authenticates with an API key and sends requests to `api.anthropic.com`. That pattern should not be mistaken for the Anthropic managed service on Google Cloud.